**A Claude Code permission check that was added and then reverted**

For one version, Claude Code applied the same permission check to a file read through a Bash redirection as to the file passed as an argument. That version was 2.1.232, dated August 13, 2026, and the check covered every platform. The next day, 2.1.233 undid it, with a narrower form planned for a later release. The syntax concerned was the input redirection `< file`.